Amara added project notes to CLAUDE.md, then logged a request from her Python agent built on the Claude Agent SDK. The system prompt looked identical to the one from before her edit, and she concluded that the file was being ignored.

An unchanged system prompt is the expected result. CLAUDE.md never alters the system prompt. The SDK takes the file's content and injects it into the conversation, where Claude reads it as project context.

To confirm delivery, Amara should check the `messages` array of the logged request, where the content appears as a system reminder, meaning context that Claude Code adds during a session. It is wrapped in `<system-reminder>` tags within a user message or, on some models, sent as a separate `system`-role message. If it is missing, she should check that her `setting_sources` option loads the project source.